**Q: I remember that background commands launched by a Claude Code subagent get cut off after an hour. Do I still need to start long jobs from the main session?**

That limit is out of date. Claude Code 2.1.260 (September 3, 2026) removed the one-hour time limit on background commands started by subagents. From that version, such commands run until they exit or are stopped, which matches how background commands behave in the main session.

A long job no longer has to be started from the main session just to avoid the one-hour cutoff. The flip side is that a command that never exits by itself is no longer ended at the hour mark, so it needs to be stopped. Run `claude --version` to confirm that you have 2.1.260 or later.